**Usage credits and the GitHub connector**

Usage credits and an enabled GitHub connector are two things that a Claude organization must have before Claude can push fixes to its pull requests. The credits cover the cost of the work. The connector, found on claude.ai under **Organization settings > Connectors**, is what makes it possible for the organization's people to link their GitHub accounts with Claude. Both are prerequisites for PR Steward, along with a check that the organization qualifies for that feature.